The production-day boundary, the point at which a plant's production day begins, gets its own direct question in Step 4 of the Claude for Manufacturing `onboarding` skill. Claude is told to ask in the plant's terms and never to assume midnight. The skill's wording is: "Your 23:00 shift runs past midnight. Does its output belong to the day it started or the day it ended, and when does your production day begin?" Files that show a 23:00 shift are the cue, and the question is asked whether or not the answer looks obvious.